Three is the maximum number of next steps Claude may offer after ranking a business owner's leads, and anything the owner already turned down this session stays off the list. One slot goes to the most relevant step, usually "call list". The other two are optional and used only when they fit: `outreach-composer`, triggered by "write this outreach", and `crm-autopilot`, triggered by "update the CRM". These limits govern the closing offer of `lead-triage` in Anthropic's Small Business plugin.